"Where do I limit it to two consultations and a short answer?" asks a developer whose agent writes product listings for a used-bicycle marketplace. She has decided the agent should get guidance from a stronger model, and she is hunting for settings on call count, response length and caching.

In Claude Managed Agents (beta), that stronger model is the advisor, which the session's primary thread can consult mid-turn. Those settings do not exist there. The advisor is its own member of the agent's `multiagent` block and has exactly two fields, `type` and `model`:

```json
"multiagent": {
  "type": "multiagent_20261001",
  "advisor": {"type": "enabled", "model": "claude-opus-5-6"}
}
```

There is no `max_uses`, no `max_tokens` and no `caching` field to add. Her only decisions are to enable the advisor and to pick its model ID. Prompt caching on the advisor's side happens automatically, with nothing to configure.